**Our request builder still attaches `top_p` out of habit. Will Claude just ignore it once we switch to the 2026-10-21 version?**

No, the request will fail. Claude API version `2026-10-21` removed three sampling parameters from Messages API requests: `temperature`, `top_p`, and `top_k`. With this header in place,

```
anthropic-version: 2026-10-21
```

a request that sends any one of the three returns a 400 error. A lone `top_p` is enough to trigger it, and choosing another model doesn't avoid it, since the rule holds on every model. Take all three parameters out of the request builder, including any defaults that it fills in automatically, before you change the version.